**Seeing which managed agents exist**

A developer who wants an inventory of agents in the Claude API's Managed Agents beta needs a read request that returns them page by page. That request is a `GET` to `/v1/agents`, and the operation is named List Agents. Because results are paginated, one call may not return every agent; the response's `next_page` cursor leads to the rest.

```http
GET /v1/agents
```